Moderator tools stay disabled until host privilege is confirmed, and both recording and participant management pass through policy checks. Those are two of three traits of one iOS design that the partner-built Zoom plugin for Claude outlines in its Meeting SDK skill; the third is starting the meeting through the host start flow with `ZAK`. The plugin, kept in Anthropic's knowledge-work-plugins repository on GitHub, calls this scenario the internal host app.